**Device-bound projects and Admin API keys**

In claude.ai's new projects experience, a project can be protected with trusted devices. A trusted device is one that a person has registered as trusted, and people can use a protected project only from such a device.

The project tag endpoints identify their caller differently. These endpoints are in beta under the header `ce-project-tags-2026-10-09`, and each request uses an Admin API key. In a family of Claude organizations linked under a parent organization, every linked organization needs its own key. None of these keys is tied to a device.

The consequence is that a request for a protected project's tags fails with `404`, and the error is identical to the one returned for a deleted project. The tags themselves are unaffected: the project keeps them while the key is unable to reach them. Software cannot separate the two cases by looking up protection status, because no API shows which projects are protected.

One organization setting explains how a project can have protection from the start. **Require trusted devices** is found under **Remote sessions** on the Capabilities page of **Organization settings** (claude.ai/admin-settings/capabilities). While it is on, a private project that someone creates on a trusted device can start out protected.

Turning the setting off does not undo this. Consider an organization that enables the requirement in March and disables it in June. A private project that began as protected in April is still protected in July, and an Admin API key that requests its tags still receives `404`. The current state of the setting therefore doesn't show whether protected projects exist in the organization.